# Worked example: a bulk reset in Claude Tag meets a group direct message

An administrator uses the Claude Tag API (beta, Claude Enterprise organizations only) to reset every listed Slack channel in a workspace. Sessions and memory must survive, so the administrator clears settings instead of removing channels. The request leaves out the reply mode because it can't be cleared.

**First item.** The update succeeds, and the channel now inherits whether Claude is on. The administrator also wants its own Claude Tag Bundle attachments gone and detaches each Bundle separately.

**Second item.** The API returns `runner_pool_restricted`. The administrator sends the request again with the environment setting omitted.

**Third item.** The update returns `400`, and the error message identifies the item as a group direct message. Nothing earlier signaled this. Slack gives such a conversation an ID in the same form as a channel's. Once Claude was used in it, it was set up like a channel, with an API ID, a place in the list, and a readable object. No field on that object distinguishes it.

For this item, the administrator has these allowed requests:

- Read it.
- Detach a Bundle that a person attached.
- Send a setup request with no settings object, which returns `200` as a read does, because the conversation is already set up.

These requests all return `400`:

- Sending settings, in either an update or a setup request
- Attaching a Bundle
- Removing the conversation
- Sending a setup request for a group direct message that isn't set up yet

A person had attached a Bundle to this conversation, so the administrator detaches it and continues to the next item without changing any settings.